**Claude returned several browser calls in one turn. Can I reply with a single combined result?**

No. With the browser use tool (`browser_toolset_20260801`) on the Claude API, each `tool_use` block gets its own `tool_result`. Put the results in a `user` message in your next request. On each result, set `tool_use_id` to the `id` of the call it answers and echo `toolset_name`, which is `"browser"`:

```json
{
  "type": "tool_result",
  "tool_use_id": "toolu_01UvHU5cDyTZ2vXKf5wCkPqR",
  "toolset_name": "browser",
  "content": [
    { "type": "text", "text": "link \"Pricing\" [ref_5]" }
  ]
}
```

A turn with `navigate` and `read_page` therefore needs two results in that message. Answer every call, because the API rejects the next request if one is left unanswered.